A job board bills employers for each bulk rewrite of their postings and needs a figure per rewrite. The developer parses every `workflow_run` event looking for token counts and finds none, then wonders whether the spending cap covers this work at all.

It does. In Claude Managed Agents (beta), the model requests of a dynamic workflow run, the multi-thread job the agent started, count toward the session's usage and its budget. Run events carry no usage figures, though. Each of the run's threads reports its own `usage`, so a run's figures come from its threads.

With the Python SDK, which sets the `managed-agents-2026-04-01` beta header automatically, the session's threads are listed like this:

```python
threads = client.beta.sessions.threads.list(session_id)
```

The billing code then reads `usage` from the threads that belong to the run.